Manual is the Claude Code permission mode in which reads are the only actions that run without a prompt. A permission mode sets what Claude may do without stopping to ask, and Manual keeps that allowance to reading. For anything else, such as editing a file, Claude Code asks the user first and needs sign-off before going ahead.